A botanical garden's app transcribes eight hundred handwritten plant labels. When one of the agents doing that batch goes quiet, the developer tries to put it away to shorten the list on screen, and it won't go. Ordinary helpers in the same job were put away without trouble.

The app is a multiagent session on Claude Managed Agents (beta), where each agent works in its own thread, an event stream with a separate conversation history. The label batch is a workflow run, the dynamic workflows mechanism for work with many pieces. A thread that belongs to a workflow run can't be archived while that run is open, even if it looks inactive.

Leave such threads alone as long as their run is open. For all other threads, idleness is the requirement: `requires_action` (waiting on a pending tool call) counts as idle, and a running thread must be interrupted first.